A backend engineer has run `claude plugin marketplace add` three times, hoping to add her team's plugin catalog. Each run reports success and then warns that her settings file `does not load (...), so Claude Code ignores the whole file`.

Repeating the command won't help yet, because Claude Code ignores the named file, along with anything the command wrote to it, until the file's error is corrected. The order that works is:

1. Read the parentheses in the warning, which name the error, such as `its "permissions" is not valid`.
2. Fix that error in the settings file.
3. Check whether the command's change is still in the file, and run the command again if it is missing.

One exception applies: if a newer Claude Code wrote the file, she should update Claude Code instead.